# Briefing: how the oncall-kit limits what the channel hears

Anthropic's oncall-kit, an unmaintained reference implementation that places Claude in an incident channel, defines its standing instructions, called routines, in `templates/routines.md`. Three of them determine how status reaches people without a steady stream of posts.

**Weather report (optional).** The kit deliberately ships no polling status service. The weather routine instead pairs a deterministic cadence guard, which decides whether a scheduled firing does anything, with a compose step gated on events. Although the schedule fires often, most firings end after two reads, post nothing and use a few hundred tokens. In the template's words, "The channel only hears about *events*; the report page absorbs everything else."

**Morning sitrep (routine 5).** This read-only weekday summary has a limit of 6 lines. Its inputs are `paging-log.md`, the `lessons.md` entries added since the previous sitrep, and the open incident records. Claude is asked to report every open incident, the log-tier observations from yesterday that merit a human eye, and zombies, which are open incidents silent past a threshold that the template sets at 24h. On a day without open incidents or log-tier entries, no message is posted.

**Routine registry (routine 4).** The list of installed routines lives on a canvas or pinned note titled "Standing work in this channel". One paste asks Claude to maintain it and to update it each time a routine is created, edited, promoted from shadow or disabled. Every entry has five fields: name, schedule, one-line purpose, live/shadow status and last-changed date. The registry ends with a fixed line: "to change when/where, edit the routine here; to change how/policy, PR {{repo}}."